**More actions or more input: two ways exposure grows**

A webpage is untrusted input for Claude's browser use tool, and extra capabilities raise exposure along two lines. Some add actions that a manipulated page could steer, which is why `file_upload` and `javascript_exec` begin switched off. Others feed additional page-controlled text into the conversation and need logs that certain automation stacks cannot provide, which explains `read_network` and `read_console`. Together these are the four optional members of `browser_toolset_20260801`, each with `"enabled": false` as its default.